**Q: Citations on, and my code only prints the first sentence of the answer. Why?**

If your code reads only the first item of `content`, it misses the rest. A Claude API response with citations enabled returns `content` as a list of several `text` blocks. Blocks that make a claim from a document carry a `citations` array. Introductions, separators such as `"\n\n"` and uncited remarks are text blocks without citations.

Loop over every block and check before reading citations. In Python, with `response` being the result of `client.messages.create`:

```python
for content in response.content:
    if hasattr(content, "citations") and content.citations:
        for citation in content.citations:
            print(citation.cited_text)
```

To rebuild the full answer, join the text of all the text blocks in order, including the separators.